**Avoiding a classic project by accident**

You can set out to create a Claude Code project, where Claude starts parallel worker sessions called threads, and end up with a classic project that only groups conversations and reference files. One setting in the **New project** dialog causes this when it is switched off: the **Project coordinator** toggle. The toggle might not be shown to you, but whenever it is, keep it enabled to get the coordinated kind of project, which is in public beta.